# Worked Example: Tuning a Validation Agent

Suppose a Claude Code plugin author starts from the validation agent template in the plugin-dev agent triggering guide (`triggering-examples.md`). The template validates code before commit or merge:

```yaml
description: Use this agent when you need to validate code before commit or merge. Typical triggers include the user signaling readiness to commit, and an explicit validation request. See "When to invoke" in the agent body.
```

```markdown
## When to invoke

- **Pre-commit validation.** The user signals readiness to commit. Run validation first and surface any issues.
- **Explicit validation request.** The user asks for the code to be validated.
```

**Problem one: the agent stays silent.** The guide's checklist asks whether `description:` names the right trigger scenarios, whether the body scenarios cover the user's actual phrasings, and whether a more-specific competing agent is winning the routing decision. Say the author finds that users write "looks done" and never mention a commit. The prescribed fix is to add or expand body scenarios and tighten the summary in `description:`. Writing a near-duplicate bullet for each phrase is discouraged, so the author names the variation inside the existing bullet:

```markdown
- **Pre-commit validation.** The user signals readiness to commit (any phrasing — 'ready to ship', 'looks done'). Run validation first and surface any issues.
```

**Problem two: the agent now fires too often.** For this symptom the guide has the author check whether the scenarios are too generic or overlap with other agents, and whether `description:` fails to say when NOT to use the agent. The author narrows the scenarios. If an exclusion is also needed, it goes in `description:` as a "Do not invoke when..." line, completed with the cases the agent should skip.